**Sessions with many tools and a launch wrapper**

Camille's platform team starts Claude Code on a self-hosted runner through a wrapper script that forwards a fixed set of arguments and environment variables. After an upgrade, ordinary sessions were fine, but the ones with a huge number of tools ran into trouble at launch.

Claude Code 2.1.341 (December 9, 2026) changed how self-hosted runner sessions with very long tool lists start. A wrapper script must pass on three things:

- the `--session-args-file` flag
- the `--sdk-url` flag
- the `CLAUDE_CONFIG_DIR` variable

The wrapper must also start version 2.1.341 or newer. Camille updates her script to forward all three, then confirms with `claude --version` that the Claude Code it launches isn't an older copy.